**The output of a failed `axt-verify` run contains two complete checkpoints. Why print both?**

They are the evidence that the history of your Access Transparency transparency log (in beta) is inconsistent. A checkpoint is a signed statement of the log's tree size and root hash, and two situations produce this output, both with exit status `1`.

In the first, the log shrank or cannot prove that it extends the checkpoint you saved. The output then carries both checkpoints and the proof, so the evidence stands on its own. In the second, two signed checkpoints have the same tree size but different root hashes, and the output carries both checkpoints.

Treat either as a security finding: keep the state file and output, and report it to your Anthropic account representative or Anthropic support.